A firm that wants a draft AI policy can get one from a policy-starter skill for Claude, which builds the draft from published model policies. The skill comes packaged with a plugin that also sorts AI use cases by the user's governance tiers, carries out impact assessments, reviews the AI terms of vendors, and tests whether the written AI policy has kept pace with actual practice. Anthropic's name for this plugin is AI Governance Legal.